**The path pattern `vN/traces/<id>_rep<k>.json`**

`vN/traces/<id>_rep<k>.json` names the trace of one case and one repetition in round `vN` of eval hill-climbing for a Claude-powered app. To restrict the analyzer subagent, which proposes changes, to train data, select the files whose `<id>` appears in `_state.json.train_ids` and list those exact paths in its brief. Copying them into a scratch directory is an equivalent option. In both cases, instruct the analyzer not to read anything else under `traces/`.